**Which Claude Desktop on 3P sessions read `autoMode` entries**

`autoMode` entries are Claude Code's rules for the Auto mode safety classifier, and session types read them from different places.

- **Tasks** read the Claude Code managed settings on the device. They get no `autoMode` entries from server-managed settings or from the user's `~/.claude/settings.json`.
- **Local Code sessions** also read the device's managed settings, unless server-managed settings or a Claude apps gateway's `code` settings take priority. They read entries from the user's `~/.claude/settings.json` as well, which the user can draft with `/auto-mode-setup` in a local Code session.